The Microsoft 365 connector for Claude, set up with a personal Microsoft account, isn't limited to the web. Anthropic's changelog gives an order of steps: the user first adds the connector in Connectors on the web and chooses Personal account. After that, the connector works in Claude for iOS and in Claude for Android as well.